**Go question: my service assembles its output fields at runtime, so there's no fixed type to describe them. Where does the schema go in a Claude request?**

Build it as a `map[string]any` and assign it to the `Schema` field of `anthropic.JSONOutputFormatParam`. In the Claude Go SDK that value is the `Format` of `anthropic.OutputConfigParam`, which is the `OutputConfig` of `anthropic.MessageNewParams`. This turns on structured outputs, so the response follows your schema. Send it with `client.Messages.New`:

```go
client := anthropic.NewClient()

message, err := client.Messages.New(context.TODO(), anthropic.MessageNewParams{
	Model:     anthropic.ModelClaudeOpus5_6,
	MaxTokens: 1024,
	Messages: []anthropic.MessageParam{
		anthropic.NewUserMessage(anthropic.NewTextBlock("Extract the ticket ID: Please close ticket T-88.")),
	},
	OutputConfig: anthropic.OutputConfigParam{
		Format: anthropic.JSONOutputFormatParam{
			Schema: map[string]any{
				"type": "object",
				"properties": map[string]any{
					"ticket_id": map[string]string{"type": "string"},
				},
				"required":             []string{"ticket_id"},
				"additionalProperties": false,
			},
		},
	},
})
```

Keep `"additionalProperties": false` on every object, and strip unsupported schema features first, because they cause a 400 error.